**Doesn't a feature that remembers things rule out zero data retention?**

*I figured persistent memory and zero data retention were contradictory.*

Not for Claude's memory tool. It is eligible for zero data retention (ZDR), with restrictions that apply to Covered Models, and it is also eligible for HIPAA readiness. Memory storage is client-side: Claude requests operations on files under `/memories`, your application runs them on your own infrastructure, and you control data retention for those files.

The eligibility covers `/v1/messages`, the Messages API endpoint, with the `memory` tool. The tool itself is stable and available on every model.